A hotel's housekeeping-roster agent has finished its first task, and the developer wants to add an "ask again" button that continues the same run. With the Python SDK and a self-hosted Claude Managed Agents server, further messages go through `client.beta.sessions.events.send`. Order matters: an event stream hands over only what happens after it has opened, so the send goes inside the stream block.

```python
with client.beta.sessions.events.stream(session_id) as stream:
    client.beta.sessions.events.send(
        session_id,
        events=[
            {
                "type": "user.message",
                "content": [{"type": "text", "text": "Who covers Sunday?"}],
            },
        ],
    )
    for event in stream:
        print(event.type)
```

Sending first and opening afterwards risks missing whatever the session emitted in between. If the finished loop will stop when a turn ends, he should let the session become idle before running it, because an earlier turn's end could stop it too soon.